`ClaudeRunnersBelowFloor` is the Prometheus alert for a fixed fleet of Claude Code self-hosted runners, the processes that execute cloud sessions on your hosts (public beta on Team and Enterprise plans). When it fires, check the runner workloads first. If all of them are running, check the Prometheus scrape targets next. The alert's summary annotation states the same order:

```yaml
annotations:
  summary: "Runners registered and scraped: {{ $value }}, below the floor. Check the runner workloads first, then the scrape targets if all are running."
```